**Q: I'm new to sandboxing in the Claude Agent SDK for TypeScript. Can I keep credentials away from sandboxed commands? And what if a command still needs a credential to do its job?**

The setting to look at is `sandbox.credentials`. Version 0.3.187 of the Claude Agent SDK for TypeScript added it to the SDK settings types for configuring denial of credential files and environment variables in sandboxed commands. That covers your first question.

Version 0.3.199 extended the same settings types for the second case. It added `mode:"mask"` and a per-credential `injectHosts` setting, which are for injecting masked credentials into sandboxed commands. So the denial settings are typed from 0.3.187 onward, while the types for `mode:"mask"` and `injectHosts` require 0.3.199 or later.